An agency account lead is willing to let an AI assistant examine a client's Bing advertising, but he first wants to know how much it covers and whether it only looks or also makes changes. The Microsoft Ads Optimizer plugin, made by Automations.app and listed in the Claude marketplace, includes 11 agent skills, and Automations.app describes all of them as read-only. The individual skill descriptions fit that limit. The skill `microsoft-ads-budget-bidding` evaluates budgets and bidding "without spending money", and `microsoft-ads-experiments` designs controlled experiments "without launching any campaign". Others, such as `microsoft-ads-account-audit` and `microsoft-ads-ad-copy`, audit accounts or draft ad text. For the account lead, the plugin's output is analysis, plans and drafts for his team to review.